Turning reasoning off, or capping it with a token budget, fails on Claude Fable 5.2. A Messages API request gets a 400 error if it carries this value:

```json
"thinking": {"type": "disabled"}
```

The same error comes back for `{"type": "enabled"}` with `budget_tokens`. Remove the `thinking` field or replace its value with `{"type": "adaptive"}`, then choose an effort level to govern thinking depth. The reason is a rule that covers every Claude Fable 5.2 request: adaptive thinking stays on.